Web fetch citations on the Claude API, which link Claude's statements to passages in fetched documents, come with display guidance in two parts. Outputs shown directly to end users should include citations to the original source. Outputs that the developer modifies before display, including by reprocessing them or combining them with the developer's own material, should show citations as appropriate based on consultation with the developer's legal team. Citations are disabled by default and are turned on with `"citations": {"enabled": true}`.